Device compliance policies in Microsoft Conditional Access are supported for Claude's Microsoft 365 connector (work or school accounts), with different timing. In Anthropic's testing, the policy is evaluated against the device the member connects from. A non-compliant device passes the connect screen, and its requests fail from the first tool call afterward. The connection carries that device record, and ongoing access is checked against it rather than the device in use until the member reconnects; the most recent connection counts. Keep the policy assigned to the Claude applications, because excluding them removes the check.